A folder of saved transcripts is all that a developer of a car-repair diagnosis assistant has so far. She ran her eval several times on the older Claude model behind the app to measure score noise, and now wants to know what kind of workload she has before paying to compare newer models.

An eval-driven cost search on the Claude API handles this with a round-0 diagnostic, run before the grid of model tiers and effort levels spends anything. It collects three signals:

1. **Output-token share**, read from the baseline transcripts she already has.
2. **Turns per task**, read from the same transcripts.
3. **Effort sensitivity**, which needs one or two cheap eval runs (called cells) on the old model at a different effort level.

Only the third signal costs new money. The results tell her where to budget repeat runs later in the search.